The owner of an online tea shop sends a monthly newsletter and a welcome series to new customers. She is considering a plugin to help with her marketing and wants to know whether her mailing service is one it recognizes.

In the marketing plugin from Anthropic's GitHub repository anthropics/knowledge-work-plugins, mailing services fall under the Email marketing category, which plugin files write as `~~email marketing`. That placeholder stands for whichever tool she connects in the category. Klaviyo is the included server, and the other options listed are Mailchimp, Brevo and Customer.io. The plugin's `.mcp.json` file pre-configures specific MCP servers, the connectors that link outside tools, yet any MCP server in the category works. A shop on Klaviyo has its server included, and a shop on Brevo, Mailchimp or Customer.io can use an MCP server for that service instead.